**Our team switched on Chat and Cowork unified. Where do I find how many of those Cowork sessions used a connector, and is the number exact?**

Read `chat_cowork_unified_metrics.sessions.distinct_session_connector_used_count` on each row returned by the Claude API's Get Connector Usage endpoint, `GET /v1/organizations/analytics/connectors`. It is the same measure as `cowork_metrics.distinct_session_connector_used_count`, the number of distinct Cowork sessions in which the connector was used, applied to activity recorded while members had Chat and Cowork unified turned on. That setting puts Cowork's features inside claude.ai chat.

Don't treat it as exact in date-range mode (`starting_date` and `ending_date`), where it is approximate and the typical error is under 2%. On aggregated rows where a distinct count can't be computed, you get null. The endpoint serves organizations on a Claude Enterprise plan and requires a key with the `read:analytics` scope.